**`"merge"` is already in our Claude apps gateway's `code` settings. Do I really need it on every laptop too?**

Yes, if you want Claude Desktop's policy values kept. In Claude Desktop on third-party (3P), the gateway's `code` settings act as the administrator policy only in a Code session that gets them. A session that starts without them follows the device's settings instead, and with Claude Code managed settings on the device, Claude Code ignores Claude Desktop's managed policy by default. Cover that case by adding the key to the Claude Code managed settings on each device:

```json
{
  "parentSettingsBehavior": "merge"
}
```

The `"merge"` value layers Claude Desktop's policy values under the Claude Code policy.